An esports league runs its infrastructure on AWS and plans an agent that compiles match recaps. The developer has a security checklist based on Anthropic's recommendations and assumes it carries over unchanged if the agent is reached through Amazon Bedrock.

Claude Managed Agents is in beta, with the beta header `managed-agents-2026-04-01`. It is offered as a beta on four platforms: the Claude API, Amazon Bedrock, Claude Platform on AWS, and Claude Models on Google Cloud (Anthropic managed).

His assumption needs checking, though. On Amazon Bedrock, some of the security settings are not available and some have other defaults, so he should find out what differs there before applying the checklist. For what the customer secures on Bedrock, AWS publishes "Security and IAM roles for Claude Managed Agents":

https://docs.aws.amazon.com/bedrock/latest/userguide/claude-managed-agents-bedrock-security.html